An agent that launches subagents (delegated helper agents) to explore code a single grep call could have searched is delegating too much. The remedy is explicit prompt guidance on when delegation is warranted. Parallelizable tasks, work needing isolated context, and independent workstreams with no shared state justify subagents. Simple tasks, sequential operations, single-file edits, and work that must keep context across steps should be done directly. Watch for this overuse with Claude Opus 4.6, which leans strongly toward subagents, and with Claude Opus 5, which delegates more readily than earlier models did.